When an active litigation matter has no legal hold in place, the claude-for-legal litigation-legal plugin splits the work between two skills. Detection comes first: the warning "Hold not issued on active litigation" is produced by `portfolio-status`. The fix comes from elsewhere, since the skill that writes the missing hold and so resolves those flags is `legal-hold`.